**Overnight agent run: how do I review it in the morning?**

*We kick off a Claude Managed Agents session before leaving and nobody watches it. What's the call to see what went on, in Python?*

List the session's past events. A live stream only delivers events emitted after it opens, so for a look back you want the list method, which retrieves the full event history. Here `client` is your Python SDK client and `session` is the session you started:

```python
events = client.beta.sessions.events.list(session.id)
for event in events.data:
    print(f"[{event.type}] {event.processed_at}")
```

Each printed line shows an event's type, such as `agent.message` or `session.status_idle`, next to its `processed_at` value. Managed Agents is in beta, and the method lives under `client.beta`.